**Hook input format in Claude Code**

The hook input format is the JSON that every Claude Code hook receives via stdin. The hook-development skill in Anthropic's plugin-dev toolkit lists five common fields: `session_id`, `transcript_path`, `cwd`, `permission_mode` and `hook_event_name`. The value of `permission_mode` is either "ask" or "allow".

```json
{
  "session_id": "abc123",
  "transcript_path": "/path/to/transcript.txt",
  "cwd": "/current/working/dir",
  "permission_mode": "ask|allow",
  "hook_event_name": "PreToolUse"
}
```